**I just changed a group mapping in Claude for Government. Do I need to wait for our identity provider's next sync before existing users update?**

No waiting for the sync is needed. Claude for Government applies each push from your identity provider to the user list through a reconciliation pass, and adding or removing a mapping on the Group mappings page starts a full reconciliation of its own. That pass re-evaluates your existing users without a new sync from the identity provider. It may not finish quickly, though. In a very large directory a full reconciliation can take hours, so some users' seat tiers or roles may not reflect the change right away.